An app built on the Agent SDK can reload skills in the middle of a session, which triggers a skills resync in Claude Code. The resync gets 30000 milliseconds by default. Running out of time doesn't stop the reload: it goes on with the skills already received, while the outstanding downloads complete in the background. To lengthen or shorten that window, set the environment variable `CLAUDE_CODE_SYNC_SKILLS_INSTALL_TIMEOUT_MS`.

```json
{
  "env": {
    "CLAUDE_CODE_SYNC_SKILLS_INSTALL_TIMEOUT_MS": "15000"
  }
}
```